Picture a prototype that calls Claude through AWS with a key and is later reworked to sign its requests with IAM credentials. Its base URL stays as it was, and so does the format of its requests. That holds because both authentication methods of Claude Platform on AWS share those two things. The prototype began on API key authentication and ended on the platform's primary method, AWS IAM with Signature Version 4 (SigV4) request signing.